The enrollment link is part of the second step in onboarding a customer who applies to Anthropic for Enterprise Frontier Safeguards (EFS) on Claude Platform. With the user profile in place, the platform sends the customer "Apply from a vendor's link", then creates the enrollment link for the profile used for the customer's internal use when the customer is ready. The exception is a customer who reports having linked that user profile already, in which case the platform creates no link.